**I assumed the Tomorrow.io Weather MCP App for Claude only covered a set list of big cities, maybe with data refreshed once a day. Is that how it works?**

No. The Claude marketplace listing for the Tomorrow.io Weather MCP App says that every widget uses real-time data and works for any location you name, so it is not described as limited to a fixed city list. The listing credits the data to Tomorrow.io's global weather intelligence platform, which powers the app. It also describes the form of the answer: when you ask about weather, air quality, pollen, or wildfire risk for anywhere in the world, you get a live, at-a-glance widget instead of a wall of text.